**Q: I'm finishing a nightly job in C# and want everything my Claude Managed Agents session produced copied into a folder per session. I've got `client` and `session` in hand. Could someone show the whole thing end to end?**

This saves what the agent wrote to `/mnt/session/outputs/` under `session_files/<session ID>`:

```csharp
var outDir = Directory.CreateDirectory(Path.Combine("session_files", session.ID));
var files = await client.Beta.Files.List(new() { ScopeID = session.ID, Betas = ["managed-agents-2026-04-01"] });
await foreach (var file in files.Paginate())
{
    if (file.Downloadable != true) continue;
    using var download = await client.Files.Download(file.ID);
    await using var target = File.Create(Path.Combine(outDir.FullName, file.ID));
    await (await download.ReadAsStream()).CopyToAsync(target);
}
```

Managed Agents is in beta, and `ScopeID` needs that `Betas` value. Files are saved by ID because the agent or the uploader chose `file.Filename`. Listing can lag a few seconds behind the session going idle, so retry if something is missing.